**No half marks for a half-right answer**

Tomás runs internal tooling at a logistics firm. His spreadsheet gives "mostly right" chatbot answers half a point, and colleagues keep arguing about which answers deserve it.

The end-to-end evaluation in the Claude Cookbook's Retrieval Augmented Generation (RAG) guide (July 2, 2024) uses a binary verdict. A judge model compares the system's Generated Answer with the reference Correct Answer and sets `is_correct` to true or false, and a partially correct answer is scored false. In the recorded run, with Claude 3.5 Sonnet judging Claude 3 Haiku's answers, three kinds of error failed:

- **Omitting a critical detail:** an answer left out the delays between `tool_use` streaming events.
- **Replacing a required step:** an answer gave "build a strong input prompt" in place of reviewing Anthropic's guide to developing test cases.
- **Describing a different access path:** an answer explained Anthropic's direct API when the question was about Bedrock.